Setting up the Zoom Video SDK for Windows and cleaning it up later are both handled on the main interface, `IZoomVideoSDK`. For setup, the application fills a `ZoomVideoSDKInitParams` struct, whose required `domain` field is `L"https://zoom.us"`, and passes it by reference to `initialize(ZoomVideoSDKInitParams& params)`. The other lifecycle method is `cleanup()`. In the Zoom plugin's Windows API reference (anthropics/knowledge-work-plugins), both calls report their result as `ZoomVideoSDKErrors`.

```cpp
IZoomVideoSDK* sdk = CreateZoomVideoSDKObj();
ZoomVideoSDKInitParams params;
params.domain = L"https://zoom.us";
// set the remaining fields of params
ZoomVideoSDKErrors initResult = sdk->initialize(params);
// ...
ZoomVideoSDKErrors cleanupResult = sdk->cleanup();
```